# Decision Guide: Which Claude API Service Tier Fits?

The Claude API has three service tiers, Priority Tier, Standard and Batch, which trade off availability, performance and cost predictability. Service tiers as a feature are legacy.

**Is the work asynchronous and able to wait?** Choose Batch. It also fits jobs that benefit from being outside your normal capacity.

**Is it an everyday use case, at pilot stage or scaling up?** Standard fits both. It is the default for all API requests, and it offers best-effort availability, with each request prioritized alongside all others.

**Do "server overloaded" errors at peak times matter, and do you hold a Priority Tier commitment?** Use that commitment. Priority Tier requests go ahead of all other requests, which helps minimize those errors. Access lasts through your contract end date.

**Do you need guaranteed capacity but have no commitment?** Priority Tier commitments can no longer be purchased, so contact Anthropic sales.

**Do you hold a commitment but want some traffic to stay off it?** Set the Messages API parameter `service_tier` per request:

| Traffic | Value | Effect |
| --- | --- | --- |
| Customer-facing chat | `"auto"` (default) | Priority Tier capacity if available, other capacity if not |
| Internal experiments | `"standard_only"` | Standard tier capacity only |

Because `"auto"` is the default, a request that omits the parameter can spend Priority Tier capacity. Opting out takes an explicit `"standard_only"`.